The `inline-tools-2026-09-15` beta header, sent on a Claude API on-demand compaction request (beta `compact-2026-09-04`), makes the returned `compaction` block record the net tool changes of the summarized messages in a `tool_changes` field. Two conditions let those changes carry over afterward. The block goes back to the API unmodified, and each request that includes the block also sends the `inline-tools-2026-09-15` header.